**Q: Claude just handed me a spec.md. What am I checking for?**

Under Claude Academy's AI-native SDLC playbook, the product owner reviews `spec.md`, Claude's requirements and design spec, against the original idea and asks two questions. First, does the spec solve the stated problem? Second, are the open questions from `intent.md`, the file recording what was asked for, either answered or carried forward?

An open question therefore doesn't have to be settled in the spec, but it must not disappear. In the playbook's insurance example, the intent asked whether third-party loss adjusters need access too. The spec records that question as not answered and carries it forward as the first area of concern, owned by security.